On Monday morning Oluwaseun, who maintains tools for a language school, starts his Linux video bot and sees it refuse to enter the room with "Failed to join session". He wants a short list of things to check.

The Zoom plugin's Video SDK Linux session-join example gives four causes. The JWT token, the signed credential passed to the bot, may be invalid. The session name on the command line may differ from the token's `tpc` claim, the field that holds the session name. The SDK credentials may be wrong. Finally, the token may have expired; the example's generators set `exp` two hours after `iat`.

Its fix is to verify the JWT payload and regenerate the token. If Oluwaseun runs the bot with `"test-session"`, the new token should carry `tpc` set to that same name.